Priya runs the backend for a tutoring app that serves students through the Claude API. When a customer changes one detail, her script fetches the customer's whole record, edits it locally and sends every field back, because she fears that anything left out will be wiped.

That round trip is unnecessary. The Claude API keeps such records as user profiles, each one describing an entity that a platform serves. The Update User Profile endpoint, part of the beta API reference, is `POST /v1/user_profiles/{user_profile_id}`. It changes the details in the request body and leaves every field that isn't sent as it was. Priya can send only the new name:

```bash
curl https://api.anthropic.com/v1/user_profiles/$USER_PROFILE_ID \
    -H 'Content-Type: application/json' \
    -H 'anthropic-version: 2026-10-21' \
    -H "Authorization: Bearer $ANTHROPIC_API_KEY" \
    -d '{"name": "Example User"}'
```

The stored access type, metadata and external details stay untouched.